A zoo's IT staff have not yet decided how much of the traffic between Claude and the feeding-schedule tools their decrypting gateway will inspect. The developer wants to file whatever part of the ticket will not change with that decision.

For an MCP tunnel in Claude Enterprise behind a forward proxy that intercepts TLS, three settings apply whether the tunnel client is exempted or all connections are inspected:

1. Pass the `anthropic-beta` header unchanged in the setup component's requests to `api.anthropic.com`.
2. Keep the `Authorization` header out of the forward proxy's logs.
3. If the zoo uses Tenant Restrictions, a network-level access control, keep `api.anthropic.com` under interception and include the organization that owns the tunnel in the Tenant Restrictions list.

Those can go in the ticket now. The settings specific to the chosen option are added once the staff decide.